A bench scientist in a small lab has no programmer to call on. His instruments each produce results in their own layout, and his one attempt at writing a script to unify them stalled after a weekend. He wonders whether a standardization tool is meant for someone like him.

He is among the intended users of Claude's Instrument Data to Allotrope skill. It is designed for lab scientists, data managers and informatics teams who work with laboratory instruments and need to bring disparate outputs into a consistent format without writing code from scratch. The skill, named `instrument-data-to-allotrope`, converts raw files into Allotrope Simple Model (ASM) JSON or flattened 2D CSVs. As an individual Claude.ai user, he downloads its ZIP file, opens skills in Claude, selects Add, chooses the upload option and picks the ZIP.